**Failed turns in the Claude tab behind a proxy**

Turns in the Claude tab can fail when a company proxy rejects requests that ask the inference provider to review shell commands. Claude Desktop 19.39161.1 or later makes those requests in **Manual** mode sessions, and no app setting disables the review. For deployments on Claude Platform on AWS that route traffic through their own proxy, the guidance is to have that proxy forward every request without modification.